A department head reviewing her colleagues' assessments keeps finding standards reworded from memory, sometimes drifting from the official text. She wants to know whether a generated math check will carry the real wording.

In the k12-check-for-understanding skill (anthropics/k12-teacher-skills), Claude resolves a standard through the Learning Commons Knowledge Graph call `find_standard_statement` when the connector is available, and is then told to store three things. The first is the verbatim statement, which goes in the meta block and is never paraphrased. The second is the standard's code. The third is the `caseIdentifierUUID`, which every later Knowledge Graph call takes, including those for learning components, progression and misconceptions. The skill also has Claude confirm that the resolved standard matches what the teacher asked for.